**`/plugin marketplace list` as a spelling check**

`/plugin marketplace list`, typed in a Claude Code session, shows the marketplaces you have added. Marketplaces are the catalogs that Claude Code installs plugins from. The list helps when `/plugin install` reports `Marketplace "<name>" not found` for a marketplace you already added: compare the name in your install line with the spelling in the list.

```text
/plugin marketplace list
/plugin install <plugin>@<name>
```